Testing status limits who can use a new Linked billing app, the OAuth app through which customers pay for a product's Claude usage from their own Claude organizations (beta on the Claude API). An app begins in testing when it is created in the Claude Console. As long as it isn't live, linking works only for people on its **Test users** list. Publishing the app is the step that takes it live.